**New to compaction here. I save only the text of each Claude reply into my history. Is that enough once threshold compaction is on? (Python)**

No. Threshold compaction (beta, Claude Messages API) returns its summary in a `compaction` block, and you must send that block back on later requests to continue with the shortened prompt. Saving only text drops it. Append the entire response content, add the next user turn, and call again with the beta and the edit:

```python
messages.append({"role": "assistant", "content": response.content})
messages.append({"role": "user", "content": "Now add error handling"})

response = client.beta.messages.create(
    betas=["compact-2026-01-12"],
    model="claude-opus-5-6",
    max_tokens=16000,
    messages=messages,
    context_management={"edits": [{"type": "compact_20260112"}]},
)
```